Every time an office manager asks Claude Cowork for help, he first downloads files from the company drive, exports a spending report, and copies chat messages into a text file. The fetching takes longer than the task.

Connectors remove that step. A connector links Claude Cowork to one of his tools, such as Google Drive, Brex or Slack, so that Cowork works directly with the system instead of with copies he has gathered by hand. To set one up, he navigates to Customize → Connectors in Cowork and connects the tool he needs. He stays in control of permissions and access. For a vendor renewal, for instance, connecting Google Drive lets Cowork pull the signed agreement and the renewal PDF from the procurement folder itself.